`cli_project.zip` and `cli_project_COMPLETE.zip` are the two downloads offered with the setup lesson for the MCP (Model Context Protocol) chatbot in Claude Academy's course "Building with the Claude API". The first, `cli_project.zip`, is the starter project: the learner extracts it to a development directory, opens it in a code editor and builds on it through the MCP lessons that follow. It includes a README with setup instructions. The second, `cli_project_COMPLETE.zip`, is the finished version, provided for checking one's work.